**One token script, two operating systems**

At a game studio, the artists use Macs and the engine programmers use Windows PCs. A tool on each machine produces the token for the studio's inference provider, but the script that fetches it sits at a different location on each operating system. Tomas, the administrator, wants both groups working from one configuration.

The Enterprise Admin Console for Claude Desktop 3P handles this with a helper script, a script on the device that supplies a credential or header for model requests. On the **Connection** page, Tomas sets **Credential kind** to **Helper script**. For a fleet of macOS and Windows devices, each system gets its own path:

- The macOS path goes in **Helper script**.
- The Windows path goes in **Helper script (Windows)**, for example `C:\Program Files\Corp\cred-helper.cmd`.

He installs the script on every device in a folder that only administrators can change.